A contractor covering for a library consortium's usual administrator must create the extra database that a backup will be loaded into. The cataloging agents run on self-hosted Claude Managed Agents on Kubernetes, and he doesn't know what the database is called or which role should own the new one.

Both names are in the deployment's connection string, found in the server values file. He checks `migrate.database.url` first. If that isn't set, he uses `database.url`. The string names `<database>` and `<role>`.

Next, he connects to the `postgres` database as a database administrator and runs this statement with the two names filled in:

```sql
CREATE DATABASE <database>_restored OWNER <role>;
```

Any PostgreSQL role can connect to a new database and read its live session text, so if the current database restricts `CONNECT` or has default privileges, he repeats those settings immediately afterward.